**Decision Guide: Two Zoom Token Errors and What to Do About Each**

The Zoom plugin for Claude, found at `partner-built/zoom-plugin` in Anthropic's knowledge-work-plugins GitHub repository, includes a REST API troubleshooting file named `common-issues.md`. Under its token expiry and scopes heading, the file pairs two error messages with two different remedies. The wording of the message decides which path to take.

**Does the error read `Access token is expired`?**

An access token is the credential that an application presents with its API calls, and this one is past its lifetime. The remedy in `common-issues.md` is to refresh the token or to request a new S2S (server-to-server) token.

**Does the error include `does not contain scopes`?**

Scopes are the permissions attached to a token, so this message is about permission and not about time. The file directs the developer to add the scopes in Marketplace and re-authorize users. The re-authorization step is the one that it marks as belonging to User OAuth, the arrangement in which users authorize the app themselves.

**Is the problem something else?**

Two companion files are named for further help:

- `common-errors.md` covers HTTP codes and Zoom error codes, and `common-issues.md` describes itself as a complement to it.
- `token-scope-playbook.md` is listed alongside it under "Also See".

If the symptom concerns paged lists or event notifications, `common-issues.md` is still the place to look, because pagination and webhooks are its other two topics.

| Message | Remedy in `common-issues.md` |
|---|---|
| `Access token is expired` | Refresh, or request a new S2S token |
| `does not contain scopes` | Add scopes in Marketplace; re-authorize users (User OAuth) |